**Where the "no issues or PRs" rule lives**

Analyzing CI without opening issues or pull requests is requested in words, not configured in options, in the Claude Cookbook notebook "The observability agent" (September 12, 2025). The Python Claude Agent SDK options for the `claude-opus-5-5` agent block only Bash, Agent, WebSearch and WebFetch, and refer to the GitHub Model Context Protocol (MCP) server as `mcp__github`. The read-only instruction is the last line of the prompt text.

```python
# last line of the prompt:
# "Do not create issues or PRs - this is a read-only analysis."
ClaudeAgentOptions(
    model="claude-opus-5-5",
    allowed_tools=["mcp__github"],
    disallowed_tools=["Bash", "Agent", "WebSearch", "WebFetch"],
)
```